**How Lovable uses Claude models: orchestration and evaluation**

Lovable, a startup whose product builds apps from plain-language descriptions, runs on an agentic architecture. Alexandre Pesant, who leads product at the company, described it in Anthropic's customer case study: "We have a harness around a main agent that can use subagents to orchestrate tasks effectively, with the right models at each step." The harness is the system surrounding the main agent, and a subagent is a secondary agent that receives a portion of the job. The main agent reasons about the build as a whole, hands smaller pieces of work to subagents, and matches each task to the model best suited to it.

Particular Claude releases marked turning points in what Lovable's users could build. In Pesant's account, Claude Sonnet 3.5 "was the first model that made agents work." He credited Claude Opus 4.5 with "the next big step change in reliability on long-horizon tasks, unlocking a new class of projects." A long-horizon task is one that extends over a long stretch of work.

Each new Claude release passes through the same evaluation, one that Lovable has run from the start. It measures how often the system hits a wall and produces an app that is broken or isn't what the user asked for. The gate matters because of who uses the product: Lovable's users often can't read the code themselves, so they are trusting the output to work.